# How to Add Color to a Zoom Team Chat Message Card

The message card reference in the partner-built Zoom plugin (Anthropic's knowledge-work-plugins repository) shows color entering a chatbot card through sidebars, which take hex values, and through buttons, which take named styles.

1. **Group the status content.** Place the components to be grouped in the nested `sections` array of a `section` component.

2. **Set a sidebar if one is wanted.** The sidebar is optional and is controlled by a hex value in `sidebar_color`.

```javascript
{
  "type": "section",
  "sidebar_color": "#3b82f6",
  "sections": [
    { "type": "message", "text": "Grouped content" }
  ]
}
```

3. **Match the hex value to the meaning.** The common colors listed are info `#3b82f6` (blue), warning `#f59e0b` (orange), error `#ef4444` (red) and success `#10b981` (green).

4. **Style each button by name.** Buttons in an `actions` component use `Primary` for blue, `Danger` for red and `Default` for gray.

```javascript
{ "text": "Reject", "value": "reject", "style": "Danger" }
```

5. **Check the result against the samples.** The sample build and error notifications share one pattern: a `head` title, a status message beside a sidebar, a `fields` block of key-value details and an `actions` row with buttons such as View Logs. The build card's sidebar is green and the error card's is red.

The sample approval request gets its color from buttons instead of a sidebar. After a `head` title, a `message`, a `fields` block and a `divider` line, its `actions` row gives Approve the `Primary` style, Reject the `Danger` style and View Details the `Default` style.